While connecting Claude to a tee-time system, a golf resort's developer grabbed a key from the team's shared vault without checking what kind it was. The log now shows `HTTP 401 Unauthorized`, and his instinct is to delete that key on the spot.

Fix the connection first. For an MCP tunnel in Claude Enterprise, a 401 in the tunnel client's log calls for checking the token's status on the tunnel's page, which an Owner opens from **Organization settings > Tunnels** in claude.ai, and then replacing the connect token.

The wrongly stored credential is a separate job. A setup token or another kind of key stays valid after being put in the wrong place, so it should be revoked. Revoking cuts off anything else that uses it, however, and a key from a shared vault may have other users. Check for other uses, then revoke it.